**Tools whose outside changes can't be reversed**

If a tool changes something outside the sandbox and you have no way to undo it, that tool deserves `always_ask`. The same value suits a tool that should not be triggered merely by end-user text relayed to the agent. Most other tools in Claude Managed Agents, which is in beta, are recommended to use `auto`. Both values are set tool by tool through `permission_policy` (C# and Go: `PermissionPolicy`; Java and PHP: `permissionPolicy`).